A solo developer on an individual Claude Console account will find it impossible to create an Admin API key. The first step is to set up an organization in the Claude Console at `platform.claude.com/settings/organization`, the Organization settings page. Companies with a Claude Console organization in place can proceed using that organization, whereas claude.ai Team plan organizations have no access. These rules govern the Admin API, home of the legacy Usage and Cost API endpoints.